A two-person recipe app has an agent that rewrites one submitted recipe at a time into a standard layout. A teammate suggests switching on the option that spreads work over several agents, though the founders have asked to keep spending low. That option in Claude Managed Agents is dynamic workflows:

```yaml
multiagent: {type: "multiagent_20261001", workflows: {type: "enabled"}}
```

It should stay off here. Every agent in a workflow run uses tokens, so dynamic workflows are a poor fit for simple jobs and for cases where the agent's cost must be kept down. The recipe rewrite is both.

Should the team later accept the cost of reformatting hundreds of recipes in one job, dynamic workflows would suit it, and that session would need a budget. A Managed Agents budget's amount is given in cents, so "500" means $5.